Rates recalled from memory have no place in a Claude API savings estimate. Per-model figures change with each model release, and even the price of a cache read differs by model, so no single number holds for all of them. Before putting a size on any lever, the `/claude-api cost-optimize` workflow therefore reads two required pages: the guide "Optimizing for cost and intelligence" and Anthropic's live Pricing page.